# Briefing for a new Team owner: cost, telemetry, and retention in unified Claude

The unified Claude experience, shown in Team plan settings as Chat and Cowork unified, lets an ordinary chat continue in an Anthropic-managed cloud session when a task calls for code or files. Three operational topics follow from that.

*Cost.* A member's seat comes with an allowance, and a task that runs code or works with files can draw more from it than a quick chat does. What happens past the allowance depends on usage credits. If the organization has turned them on, the extra work is billed at standard rates until it reaches any organization-wide spend limit. That limit is set in Organization settings > Usage. Limits for individual members exist too, though only for some organizations.

*Telemetry.* OpenTelemetry export is found in Organization settings > Data and privacy. For an organization that has set it up, the cloud session behind a chat emits the same events as any other cloud session.

*Retention.* Conversations remain until the member who has them deletes them. Projects act as a unit: when the user deletes a project, the conversations in it are deleted, and so is the project memory. The deletion process completes in the background. Two kinds of content may be retained by Anthropic afterward, namely content flagged by its trust and safety systems and content it must keep by law.